**Exact beta constant for the MCP connector in Go?**

Terse one: which `Betas` value, which client method, which params type?

**Answer:** The MCP connector, which connects a Claude API request to an MCP server by URL, is in beta. In the Anthropic Go SDK, the constant is `anthropic.AnthropicBetaMCPClient2025_11_20`, the method is `client.Beta.Messages.New`, and the params type is `anthropic.BetaMessageNewParams`. The request needs both `MCPServers` and a toolset naming the same server.

```go
response, err := client.Beta.Messages.New(ctx, anthropic.BetaMessageNewParams{
    Model:     "claude-opus-5-6",
    MaxTokens: 16000,
    Betas:     []anthropic.AnthropicBeta{anthropic.AnthropicBetaMCPClient2025_11_20},
    MCPServers: []anthropic.BetaRequestMCPServerURLDefinitionParam{
        {URL: "https://mcp.example.com/mcp", Name: "my-server"},
    },
    Tools: []anthropic.BetaToolUnionParam{
        {OfMCPToolset: &anthropic.BetaMCPToolsetParam{MCPServerName: "my-server"}},
    },
    Messages: []anthropic.BetaMessageParam{
        anthropic.NewBetaUserMessage(anthropic.NewBetaTextBlock("List my open tickets")),
    },
})
```